Which version of the GNU General Public License a licensee may use depends on what the program says. If it names no version at all, the licensee may pick from every version the Free Software Foundation has ever published. If it names a numbered version together with the words "or any later version", the choice is between that version and any later Foundation release of the license. Both rules come from section 14 of GPLv3, whose text Anthropic's anthropics/skills repository includes for FFmpeg 7.0.2.